Testing a page for a roofing contractor, Sam clicks Copy and sees a keyboard hint where he expected a confirmation. The copy block script in the artifact style guide of Anthropic's Small Business plugin explains it:

```js
function copyBlock(btn) {
  const text = btn.nextElementSibling.textContent;
  const done = () => { btn.textContent = 'Copied'; setTimeout(() => btn.textContent = 'Copy', 1500); };
  if (navigator.clipboard?.writeText) {
    navigator.clipboard.writeText(text).then(done).catch(() => fallbackSelect(btn));
  } else {
    fallbackSelect(btn);
  }
}
function fallbackSelect(btn) {
  const range = document.createRange();
  range.selectNodeContents(btn.nextElementSibling);
  const sel = window.getSelection();
  sel.removeAllRanges();
  sel.addRange(range);
  btn.textContent = 'Selected — press Cmd/Ctrl+C';
}
```

`copyBlock(btn)` reads the element after the button, the `<pre>` holding the text, and passes its text to `navigator.clipboard.writeText`. On success the button shows "Copied" for 1500 ms, then returns to "Copy". If the API is missing or the call fails, `fallbackSelect(btn)` selects the text with `document.createRange()` and `window.getSelection()` and relabels the button "Selected — press Cmd/Ctrl+C". Sam saw that fallback.